A promptable offering is limited in whom it can serve with Enterprise Frontier Safeguards (EFS). When you offer EFS to your own customers, called end customers, an offering with this classification can extend EFS only to the end customers who are eligible. The rule also fixes a point in time: each end customer has to be eligible when you first serve them.